# Worked example: finding one day's chat activity by project with the Claude API

Suppose an analyst wants to see how chat activity was spread across an organization's projects on a particular day. The questions below lead to the matching Claude API call.

**Which part of the API covers this?** The question is about an organization's activity, so the place to look is organization analytics, which Anthropic documents in the beta part of the Claude API reference. Chat has its own page there, under apps.

**Which operation fits?** Get Chat Project Usage does, because it returns activity on a per-project basis and covers a given day. Both properties match what the analyst asked for.

**What does the request look like?** The HTTP method is GET, and the path ends in `apps/chat/projects`:

```
GET /v1/organizations/analytics/apps/chat/projects
```

**How do the results arrive?** The endpoint uses cursor-based pagination. In that scheme, results are divided into pages, and a cursor marks the point from which the next page continues. The analyst should therefore be ready to follow the cursor through further pages before treating the day's list of projects as complete.

**What if the question covered several days?** Get Chat Project Usage is defined as activity for a given day, so the analyst would treat each day as its own lookup and page through each day's projects in turn.